While comparing vendors, a procurement analyst finds two similar names for an Anthropic vulnerability scanner in his notes and wonders whether they are separate products, and whether anyone has tried the tool on real code. They are one product: Claude Security was previously known as Claude Code Security. Before its public beta, Anthropic says, it was tested by hundreds of organizations of all sizes in a limited research preview, where it helped teams scan their codebases for vulnerabilities and generate targeted patches. Anthropic states that feedback from those organizations shaped the public beta release, which made Claude Security available to all Claude Enterprise customers. The analyst can merge the two entries under the current name.